**Q: What did Anthropic mean when it said the Thomson Reuters CoCounsel integration "runs both ways"?**

It meant that CoCounsel is built on Claude technology and that Claude can also connect to CoCounsel. The first direction was shown at Anthropic's Briefing: Enterprise Agents event in February, where Thomson Reuters showcased CoCounsel rebuilt on the Claude Agent SDK. The second came with Anthropic's "Claude for the legal industry" release, which included a Thomson Reuters MCP connector (a link between Claude and outside software) connecting Claude to CoCounsel Legal. With that release, the integration ran in both directions. Anthropic said that Harvey, Solve Intelligence and others were doing the same.